**Session fields of `ClaudeAgentOptions` (Python Agent SDK)**

`ClaudeAgentOptions`, the Python Agent SDK's configuration dataclass, has ten session-related fields. Three are booleans that default to `False`: `continue_conversation`, `fork_session` and `enable_file_checkpointing`. Five default to `None`: `resume`, `session_id`, `resume_session_at`, `resume_drops_turn` and `session_store`. The remaining two have their own defaults, `"batched"` for `session_store_flush` and `60_000` for `load_timeout_ms`.

```python
continue_conversation: bool = False
resume: str | None = None
session_id: str | None = None
fork_session: bool = False
resume_session_at: str | None = None
resume_drops_turn: str | None = None
enable_file_checkpointing: bool = False
session_store: SessionStore | None = None
session_store_flush: SessionStoreFlushMode = "batched"
load_timeout_ms: int = 60_000
```